If an agent runs on a Mythos or Fable model, can it reconsider its plan after a tool returns? It can on `claude-mythos-preview`, `claude-mythos-5`, `claude-mythos-5-1` and `claude-mythos-5-2`, and likewise on `claude-fable-5`, `claude-fable-5-1` and `claude-fable-5-2`. All of these appear among the supported models for interleaved thinking, the Claude Platform feature for thinking between tool calls.